**`No commands match "/name"` in Claude Code**

`No commands match "/name"` is the message Claude Code shows when nothing in the `/` command menu matches what you typed. The `/` menu is the list of slash commands that Claude Code filters as you enter letters. The message doesn't prove that the command doesn't exist: most commands that aren't available to you are left out of the menu, and a partial name never brings up a hidden command such as `/heapdump`.